**Q: New to this. Claude stopped partway through a turn with Resumable Messages on, and I have no token I can use to resume. What now?**

With Resumable Messages (beta on the Claude Platform), a resumption token is what lets a later request pick up an unfinished turn. Without a usable one, you have three routes:

1. Retry an earlier resuming request, meaning one that carried a token.
2. Start the turn again.
3. Ask Claude to continue by sending a new `user` message.

Check two things first. If the stop reason is `end_turn` or `tool_use`, that stop has its own steps, so handle it by those. If the context window is full, the fix is to shorten the conversation and start again.